**How a person, role or root user appears as a memory store's creator**

A person who created an Amazon Bedrock memory store (a named container for agent memories) is described by an identity provider and a subject at that provider, which are `issuer` and `subject` in `created_by.person_actor`. An IAM role is described by its ARN and unique ID, which are `arn` and `role_id` in `created_by.role_actor`. For the root user there is just an ARN, the field `arn` in `created_by.root_user_actor`. These read-only fields belong to `anthropic_beta_bedrock_memory_store`, a data source in the Anthropic Terraform provider, which is in public beta.